A macro trader has a question spanning several markets and would rather type it as an ordinary sentence than gather prices and build the calculation by hand. Anthropic's guide "The AI Investment Firm" says traders can put cross-asset questions to Claude in plain language.

The guide describes three steps after the question is asked. First, Claude pulls prices through market-data connectors. Second, it runs the calculations in code with the pricing tools. Third, it writes up the result for the trader. The prices therefore come from the connected data, and the figures come from code that uses the pricing tools. According to the guide, the outcome is that traders get same-day answers to cross-asset questions.